`/employment-legal:matter-workspace new <slug>`, in the employment-legal plugin of Anthropic's claude-for-legal repository, creates three files once its intake interview is done. It writes `matter.md` from a template, seeds `history.md` with a single "Opened" entry and creates an empty `notes.md`. The skill tells Claude not to auto-switch to the new matter. Claude is instead to ask whether the user wants to switch now, naming this command:

```
/employment-legal:matter-workspace switch <slug>
```